A property manager on Windows has Claude pulling maintenance tickets from a tenant portal when the site asks for a password. She uses no password manager and wonders where to enter it.

For sign-ins during a Claude in Chrome task, Claude can show a secure sign-in form in Claude Desktop, on the computer where Chrome is open. She first checks that the form names the site she expects, then enters her password or one-time code, and the browser fills it in. Support for PINs and API keys is rolling out gradually.

The form works in chats and Claude Cowork tasks when Claude Desktop is open on macOS or Windows. It isn't available for some organizations, including those that have enabled HIPAA, or on every site. If it doesn't appear, she signs in on the site herself and doesn't type the password into the chat.